Each ticket purchase on a concert-booking site triggers a serverless function that has Claude draft a seating-and-transport guide. The function feels slow to start, and the account lists thousands of near-identical configurations that nothing uses.

Both symptoms come from calling `agents.create()` on every invocation of Claude Managed Agents (beta). Each call leaves behind an orphaned agent and pays the create latency for nothing. Creating the agent, the saved config, is setup; creating a session, one run, is runtime. The fix moves `agents.create()` out of the hot path, into a setup script or a guarded block, shown here in Python:

```python
agent_id = load_agent_id()  # the site's own helper
if agent_id is None:
    agent = client.beta.agents.create(**AGENT_CONFIG)
    agent_id = agent.id
    save_agent(agent.id, agent.version)
```

Per purchase, the function then only loads the stored ID and calls `sessions.create()`.